Structured outputs, the feature that guarantees schema conformance for Claude's responses, came out of beta on the Claude API on January 29, 2026 for three models: Claude Opus 4.5, Claude Sonnet 4.5, and Claude Haiku 4.5. The release expanded schema support, improved grammar compilation latency, and simplified the integration path. Haiku 4.5 had been supported since December 4, 2025. The feature stayed in beta on Amazon Bedrock and Microsoft Foundry.